**How `plugin_ids_incomplete` qualifies the plugin lists**

`plugin_ids_incomplete` tells you how far to trust `plugin_ids_added` and `plugin_ids_removed`, which each list up to 100 plugins in `ccr_agent_proxy_profile_updated`, the Activity Feed event for a changed Claude Tag Bundle. It is `true` when plugins might be left out, as when a list was cut at 100, when a removed entry wasn't a valid plugin ID, or when the organization uses a customer-managed encryption key or couldn't be checked for one. In that last case both lists can be empty. An event lacking any `plugin_ids_incomplete` value doesn't name the changed plugins. The Claude Tag API is a Claude Enterprise-only beta.